A finance analyst at a construction supplier must show what the company's AI spending has returned. So far his spreadsheet has one line, a canceled vendor contract, and he suspects it understates things.

Step 3 of Anthropic's Enterprise AI Transformation Guide, "Scale impact," recommends a comprehensive return-on-investment (ROI) framework that captures value beyond simple cost savings. Its financial side has two parts. One is hard savings, from reduced headcount needs, vendor costs, or operational expenses. The other is productivity gains, measured in time saved and output increased.

The guide's reason for measuring is that pilot wins "mean nothing if they stay isolated," and measured, broadcast results inspire broader adoption. The analyst's canceled contract belongs under vendor costs. He would add lines for the other savings and for time and output. The guide treats strategic benefits as equally important to these figures.